Finding the prior knowledge that a math standard depends on may not succeed at the first try, so Claude is given three ordered options and told to halt as soon as one produces an answer. A Knowledge Graph (KG) query comes first. Next is the nearest Common Core prerequisite, presented as a CCSS proxy. Last, where Common Core has no analog, comes the line "Prerequisite concept: [description] — specific standard not available for this state framework." This sequence is the fallback chain in `references/math.md` of Anthropic's `k12-lesson-differentiation` skill.